# Worked example: keeping a required sandbox and Claude's iOS Simulator tools

An administrator manages Macs running Claude Desktop v5.1231.0 or later. Developers use the iOS Simulator pane in Claude Code Desktop (public beta, macOS) and report that Claude no longer builds or runs their apps, although they can still tap in the pane.

**Step 1: find the cause.** On these versions, Claude's simulator tools are off when `sandbox.enabled: true` and `sandbox.allowUnsandboxedCommands: false` are set together in either location:

* On claude.ai, in server-managed settings that the desktop app has fetched
* On the Mac, in the `com.anthropic.claudecode` MDM profile, or in the managed settings file if no such profile sets a policy key

Here, both keys are in the managed settings file only, and no MDM profile sets a policy key.

**Step 2: add the exception.** The administrator edits `managed-settings.json`:

```json
{
  "sandbox": {
    "enabled": true,
    "allowUnsandboxedCommands": false
  },
  "allowMobileSimulatorToolsOutsideSandbox": true
}
```

The desktop app evaluates claude.ai and the Mac separately. Had the two `sandbox` keys also been in server-managed settings, the new key would be needed there as well.

**Warning:** build scripts and apps that Claude runs through the simulator tools execute on the Mac outside the sandbox.

**Step 3: clear competing settings.** The exception has no effect while `disableMobileSimulatorTools` is `true` or `allowedWorkspaceFolders` is set on the Mac. The administrator removes whichever is present.

**Step 4: reload and confirm.** Each user quits and reopens Claude Desktop so it reloads managed settings. One developer then opens the simulator pane and asks Claude to build and run their app.